**Q: I'm replacing the connect token on our Claude Enterprise MCP tunnels. One install is Helm under a custom name, one uses Argo CD, one is Docker Compose. How do I adapt the commands?**

These conventions hold unless a particular step says otherwise:

- **Helm:** commands assume `values.yaml` and the name `mcp-tunnel`.
- **Another install name:** put your name in place of `mcp-tunnel` in every step and command for that install, including those on linked pages.
- **Argo CD or `kubectl apply`, Kustomize included:** use the Helm instructions wherever your tool has none of its own.
- **Docker Compose:** run the commands in the install's deployment directory.

So your custom Helm install substitutes its name, Argo CD falls back on the Helm steps, and the Compose work starts in that install's deployment directory.